`actor.type` is the discriminator of the `actor` union in Inference hooks frames, which Anthropic sends to the AI security servers of Claude Enterprise organizations only. Today the sole kind sent is `"user"`. Servers must ignore new values, and a future kind of actor promises nothing more than the presence of `type`. Labels work the same way: when a label's `type` is unrecognized, `type` is the only field sure to be there.